**Q: Where do I change how long users stay signed in to Claude Desktop with in-app AWS sign-in? And can I kick one person out early?**

Both controls are in AWS. For in-app AWS sign-in in Claude Desktop on 3P with Amazon Bedrock, the **AWS access portal session duration** setting controls how long users stay signed in across app restarts. You'll find it under IAM Identity Center → **Settings** → **Authentication**. The session defaults to 8 hours and is configurable up to 90 days.

To force one user to sign in again sooner, delete their active session from the IAM Identity Center console. When the app's stored token expires or is revoked, it shows a **Sign in again** prompt that reopens the AWS access portal in the browser.